**Which set has the plugin you want?**

Someone in Claude who needs Drug research, Omics datasets, Pathways, Single cell, Gene regulation, Cancer genomics, Human genetics, Small molecules, Protein design, Protein structure, Gene and protein lookup, or Biomedical literature will find all twelve plugins in the set called **Claude Science: Life sciences**. One plugin sits elsewhere. The plugin that shares the product's name, **Claude Science**, belongs to the other set, **Claude Science: Research and analysis**.